**Missing versus Untracked in the TRES Finance validation report**

Two statuses in the report produced by the `tres-asset-balance-validation` skill (TRES Finance plugin for Claude Code) describe assets found on only one side of the comparison between TRES Finance and DeBank. They point in opposite directions.

| | Missing | Untracked |
|---|---|---|
| Where the asset appears | In TRES, not found in DeBank | In DeBank, not tracked in TRES |
| Badge color | Grey | Blue |
| Usual cause, according to the skill | Spam or airdrop tokens that DeBank filters out | Tokens on chains not configured in TRES, or small dust amounts |

For Missing assets, the skill names HEX and ASCZBR as examples of the spam or airdrop tokens involved, and it calls this explanation typical rather than universal. For Untracked assets, the explanation lies in coverage: the skill states that DeBank's `all_token_list` covers all chains, so a token held on a chain that has not been configured in TRES shows up as "Untracked".

A third group receives neither label. The skill applies a price filter, and tokens with `price < $0.01` are excluded from all of its reports. That threshold takes in zero-price tokens, tokens with a null price and micro-cap tokens.

Both statuses are counted in the summary cards, alongside wallets checked, assets compared, matched, minor, major and position assets, and the match rate as a percentage. In the HTML version, each also has its own button in the filter bar, whose full set is All, Match, Minor, Major, Missing, Untracked and Position. The PDF version has no filter bar.